**Choose file…** is the button in step 1 of the import wizard in Claude Desktop on third-party (3P) that loads a claude.ai export the user has already downloaded. The user clicks it and selects the export's `.zip` file. When the export came as more than one `.zip` file, the user downloads every one and selects them together. The option to import from a file is turned off if an administrator has set `allowedOrganizationUuids` under `claudeAiImport`.